A school district's purchasing portal needs a "Decline" action for employees who ask for a bigger Claude allowance, and supervisors prefer to explain the decision themselves instead of having an automatic email arrive first.

For Claude Enterprise organizations, the Spend Limits API denies a pending increase request with `POST /v1/organizations/spend_limit_increase_requests/{id}/deny`. It requires an Enterprise Admin API key with the `write:spend_limits` scope. In the Python SDK:

```python
import anthropic

client = anthropic.Anthropic()

increase_request = client.beta.organization.spend_limits.increase_requests.deny(
    "slir_01AbCdEfGhIjKlMnOpQrSt", suppress_notification=True
)
print(increase_request.id, increase_request.status)
```

`suppress_notification=True` stops the email that Anthropic sends the member by default. The `denied` status is terminal for that request, but the member can send a new one right away, because only a `pending` request blocks another. An admin can also raise the member's limit directly at any time.